The `cache_control` parameter of the Claude Messages API marks where the reusable part of a prompt ends when you use explicit cache breakpoints for prompt caching. Static content belongs at the beginning of the prompt, ahead of that marker: tool definitions, system instructions, context and examples. In this request fragment, the system block is the last reusable piece, so it carries the marker:

```json
"system": [
  {
    "type": "text",
    "text": "You are a helpful assistant.",
    "cache_control": { "type": "ephemeral" }
  }
]
```